**`setSpokenLanguage()`**

`setSpokenLanguage()` is the Live Transcription Helper method that sets the spoken language for live transcription in the Zoom Video SDK for Linux. Its argument is a language ID, read with `getLTTLanguageID()` from one of the entries returned by `getAvailableSpokenLanguages()`, whose return type is `IVideoSDKVector<ILiveTranscriptionLanguage*>*`. The example in the partner-built Zoom plugin's singleton-hierarchy guide (anthropics/knowledge-work-plugins) picks the first entry in the list.

```cpp
IZoomVideoSDKLiveTranscriptionHelper* trans = video_sdk_obj->getLiveTranscriptionHelper();

IVideoSDKVector<ILiveTranscriptionLanguage*>* langs = trans->getAvailableSpokenLanguages();
trans->setSpokenLanguage(langs->GetItem(0)->getLTTLanguageID());
```